Suppose an AWS customer plans to use the SDK tool runner, which automates running tools for Claude, with Managed Agents as well as the Messages API. Neither Bedrock option fits: on Amazon Bedrock (bedrock-runtime) and on Amazon Bedrock, tool runner support is listed for the Messages API only. The AWS route that shows both APIs is Claude Platform on AWS. Status is the same across all three routes, namely beta, with every Claude model included.